**Q: A colleague said the Windsor.ai for Organic Traffic plugin ships with six skills. Is that the right count, and what are they called?**

Six is right. The Windsor.ai for Organic Traffic plugin in the Claude marketplace includes these skills:

- `google-analytics-4`
- `google-business-profile`
- `google-search-console`
- `organic-traffic-get-started`
- `organic-traffic-insights`
- `seo-tools`

The first three each center on one Google product. The `organic-traffic-get-started` skill handles setup, `organic-traffic-insights` reports and compares traffic across several sources, and `seo-tools` reads data from SEO and webmaster tools such as Semrush, Ahrefs and Bing Webmaster Tools. The plugin's slash commands and its agent are listed separately from these six.